**Is Claude in Slack only useful in shared team channels? I'd like something more like a personal workspace.**

Claude Tag, the Slack version of Claude that you call with `@Claude`, has a use case for that named "Work from your own channel", and it is open to anyone. There Claude does three things: it answers scratch questions, it digests channels you don't follow, and it chases what you said you'd do. None of this requires a connection, the term for a tool that an admin links to a channel. An issue tracker or GitHub is optional for this use case, so you can start with neither one linked.